**How Claude Code picks the language you dictate in**

English is what Claude Code voice dictation uses when no language has been configured. Inside the VS Code extension, VS Code's own `accessibility.voice.speechLanguage` value is consulted ahead of that English default. Both fallbacks come into play when one Claude Code value is empty, and that value is shared with the language Claude replies in: the `language` setting.